A sheet-music transposition helper runs on Claude, and its author has been telling a review subagent to "skip the held-out cases" without saying which files those are. They want something the subagent can follow exactly.

The eval hill-climbing layout used by `/claude-api hillclimb` makes this mechanical. Each trace has a predictable name, with `N` for the round's variant and `k` for the repetition:

```
vN/traces/<id>_rep<k>.json
```

The ids of the train cases, the only ones whose transcripts may be read, are stored in `_state.json.train_ids`. To brief the analyzer (the subagent that proposes the next change), the author collects the previous round's paths whose `<id>` is in that list and passes those exact paths. Copying the files into a scratch directory works equally well. Either way, the analyzer is also told not to read anything else under `traces/`.